**Q: I'm reading older Claude material from 2024 and keep seeing the Claude 3 family mentioned. Which of those models was supposed to respond quickest?**

Claude 3 Haiku. In the evaluation of the Claude Cookbook guide on retrieval augmented generation, published July 2, 2024, both the reference answer and the generated answer named Claude 3 Haiku as having the fastest comparative latency. Latency here means how long you wait for the model's response, and "comparative" means measured against the other Claude models. The ranking belongs to the Claude 3 era, when that guide was recorded, and it says nothing about how models released later compare.